**Q: My understanding is that when Kepler gives a number inside Claude, it points to the specific spot in the document, and doesn't just name the filing. Have I got that right?**

Yes, according to Kepler's listing in the Claude marketplace. The listing says the plugin returns verified figures "with every number traced back to its source document, page, and line item." The trace therefore has three levels: which document the number came from, which page of that document, and which line item. Those details tell an analyst where to look when checking a figure against the original. Note that "verified" and the tracing promise are the listing's own claims about the plugin. The material Kepler draws on consists of SEC filings, earnings transcripts and market data.